Decide before the first request whether a conversation will use server-side fallback. On a Claude API message thread (beta), where later turns send only new messages and the previous response `id`, fallback can't be limited to selected turns, such as only the longest or most important ones. Code that adds the setting conditionally per turn needs to make that choice once per thread. The `fallbacks` field then goes on every request of the thread or on none.